**Q: What do I get back when I pull skill analytics from the Claude API? I want to design my table before I write the job.**

The Get Skill Usage endpoint returns `data`, an array of `AnalyticsSkillActivity` objects. It is available to organizations on a Claude Enterprise plan and needs an API key with the `read:analytics` scope.

```
GET /v1/organizations/analytics/skills?date=2026-07-01
```

Each row includes three count fields: `distinct_user_count`, `invocation_count` and `enable_count`. It also has two monetary fields, `attributed_list_price` and `estimated_overage_spend`, with `currency` naming their currency. Per-product activity sits in four nested objects: `chat_metrics` for claude.ai, `claude_code_metrics` for Claude Code, `cowork_metrics` for Cowork, and `office_metrics` for Office Agent. Allow nulls in your columns for `invocation_count`, `enable_count`, `currency` and both amounts, while `distinct_user_count` is always a number.